# Design note: a quarterly usage report by RBAC group

**Goal.** One row per RBAC (role-based access) group for January through March 2026, from the Claude API's List User Activity endpoint. It is part of the beta organization analytics API, needs a Claude Enterprise plan, and is called with a `read:analytics` key.

```http
GET /v1/organizations/analytics/users?starting_date=2026-01-01&ending_date=2026-04-01&group_by[]=rbac_group_id
```

**Why a server-side rollup.** Passing `starting_date` makes the endpoint aggregate over the full range. Addable counters are summed across days. Distinct counts are treated with more care, because adding daily values could count the same thing twice, and the endpoint never sums where that could happen. Depending on the field, the range value is recomputed exactly over the window, approximated with a typical error under 2%, returned as null, or, for creation-event counts whose daily values cannot overlap, given as a per-day sum that is exact. Each field's description says which method applies, so the report must accept nulls and label approximate columns.

**Why an explicit end.** `ending_date` is exclusive, which makes April 1 the right boundary. It requires `starting_date`, may be no later than today, and may be at most 366 days after the start, so a window longer than that needs several requests. Left out, it resolves to today once, at the first page, and is reused while paging. A fixed value keeps reruns on the same window.

**No grand total from group rows.** `rbac_group_id` is the single supported grouping. A person is attributed to every group they held at any time during each covered UTC day, so the groups are not an exclusive partition and their sum can exceed org-level totals. The report omits a total line under the group table.

**Paging.** Grouped rows carry the group value as an additional field and page through `next_page` exactly as ungrouped rows do.